**Finding the specific error code after archiving a Workspace (Claude API)**

When a request to archive a Workspace comes back with an error, it can be one of the general HTTP errors shared by every method, or one of the codes particular to this operation. To read a particular code, such as `storage_attached_during_archive`, look in the response body under `error`, then `details`, then `error_code`. That path, `error.details.error_code`, holds the endpoint-specific codes of the Claude API's Archive Workspace endpoint.